**Q: Didn't Anthropic just patch the specific attacks Apollo Research handed over? That wouldn't prove much about auto mode.**

Anthropic argues otherwise, based on how the re-test was set up. After Anthropic hardened the classifier behind Claude Code's auto mode, Apollo Research re-tested it on a separate held-out attack set that Anthropic never had access to. Auto mode caught about half of the attacks it previously missed. There was a cost: it missed about 2% of the attacks it previously caught. Because Anthropic couldn't tune against the held-out set, it says the result suggests the hardening generalizes to new attacks rather than patching the specific ones Apollo shared.